**Email format declared, but not checked**

A schema that marks a string as an email address passes without complaint in a non-interactive Claude Code run, yet the returned value is not held to that format. A script that depends on the format has to verify the value itself. The reason is how `claude -p` handles the `format` keyword in a `--json-schema` definition: it is allowed, read as an annotation, and left unenforced.

```json
{"type":"string","format":"email"}
```